**Q: Which credential types do Claude Managed Agents vaults take?**

The CMA API reference in Anthropic's launch-your-agent skill shows three values for a credential's `auth.type`. A `static_bearer` credential carries `mcp_server_url` and `token` for an MCP server. An `mcp_oauth` credential carries `mcp_server_url`, `access_token`, `expires_at` and `refresh`. An `environment_variable` credential carries `secret_name`, `secret_value` and a `networking` setting, such as `limited` with `allowed_hosts`.

```json
{"display_name":"Linear key","auth":{"type":"static_bearer","mcp_server_url":"https://mcp.linear.app/mcp","token":"..."}}

{"auth":{"type":"mcp_oauth","mcp_server_url":"...","access_token":"...","expires_at":"...","refresh":{...}}}

{"auth":{"type":"environment_variable","secret_name":"NOTION_API_KEY","secret_value":"...",
 "networking":{"type":"limited","allowed_hosts":["api.notion.com"]}}}
```

Each body is sent to `POST /v1/vaults/$VAULT_ID/credentials`, and the secrets in it are write-only once stored.